A farm-equipment marketplace calls Claude with Anthropic's AWS client and keeps its key in `ANTHROPIC_AWS_API_KEY`. The developer has heard that API keys are moving to a new header and assumes this affects only the main client.

The AWS clients move too. With the SDKs for Claude API version `2026-10-21`, the key option and `ANTHROPIC_AWS_API_KEY` are sent as `Authorization: Bearer <key>` instead of `X-Api-Key` in these clients:

- Python: `api_key` of `AnthropicAWS`
- TypeScript: `apiKey` in `@anthropic-ai/aws-sdk`
- C#: `ApiKey` in `AwsClientOptions`, in the `Anthropic.Aws` release that depends on v13
- Go: `APIKey` in `aws.ClientConfig`
- PHP: `apiKey` of `Anthropic\Aws\Client`
- Ruby: `api_key:` of `Anthropic::AWSClient`

Java differs, because `apiKey` on the `AwsBackend` builder was already a bearer token. In the other six languages, the developer should update proxies and code that read `X-Api-Key`.